Nothing happens. A developer at a wedding-planning startup has defined an autonomous assistant, complete with model and instructions, and configured a place for it to run, yet no seating chart appears.

What is missing in Claude Managed Agents (beta) is a session. A session is a running agent instance within an environment, and it performs a specific task and generates outputs. The two things he already built play other roles. The agent is the definition (model, system prompt, tools, MCP servers, and skills), and the environment is the configuration for where sessions run.

His next step follows the standard workflow: start a session for the task, here one couple's seating chart, and then stream the agent's responses. Sessions are stateful resources, so the transcript of that seating-chart job persists until he deletes it.